**Is a secret key mandatory for talking to Claude? I'd rather not have one more credential to look after.**

Not always. A Developer API key, the secret you create in the Claude Console so that your code can call the Claude API, is one way to authenticate, but Claude Platform also has authentication methods that don't use a key. Before you generate one, look at "Choose your path" on the Authentication page of the Claude Platform docs, which helps you pick a keyless method. If you do settle on a key, you create it on the Console's API keys page and set it in the `ANTHROPIC_API_KEY` environment variable.